`compliance_review_case` and `compliance_review_notice` are the two object types that polling returns from Anthropic's Safety Cases API (beta, Compliance API). The first is a Safety Case, with an ID such as `rvc_01Hq3Zt8KpWv5NcR2yLbXs7D`. The second is a Safety Notice, a message from Anthropic, with an ID such as `rvn_01Jt5Yw2MnQx8VbK4zRcHd6F`. List responses hold the objects in `data` and the pagination value in `next_page`. To read one Safety Case, send `GET /v1/compliance/review/cases/{case_id}`.